Four mistakes to avoid when building Claude Code plugin agents are a generic description with no trigger scenarios, the same color on every agent, tool access beyond what is necessary, and no testing. The recommended practice is different: the description names 2-4 trigger scenarios in prose, a "When to invoke" section in the body holds the detailed worked scenarios as prose bullets, the model is `inherit` barring a specific need, and tools follow least privilege. Both the warnings and the recommendations belong to the plugin-dev toolkit's agent-development skill.